ToolUniverse, a plugin in the Claude marketplace on claude.com, includes a connector. Under "What's included," the listing shows an item tied to Github.com, labelled as a Connector and marked "Runs on your computer." A person who uses the ToolUniverse plugin therefore gets a connector that operates on their own machine.